**Which `ant` version do I need for `ant apply`?**

*I installed Anthropic's `ant` CLI a while back. If it has the `apply` command, I'm good to sync my Managed Agents files, yes?*

Having the command isn't enough. `ant apply`, which syncs resource files in your repo to Managed Agents, needs `ant` 2.18.0 or later, because earlier versions can refuse to apply some agents and deployments. Check what you have:

```sh
ant --version
```

If it's older, upgrade. On Linux, WSL and macOS, running the install script again installs the latest release:

```sh
curl -fsSL https://platform.claude.com/install/ant.sh | sh
```